**The fix for cross-account Bedrock authentication in Claude Code**

Cross-account access on Bedrock had an authentication problem in Claude Code: if ambient AWS credentials resolved, the configured credential export was passed over. The release of May 13, 2026, version 2.1.141, removed that skip. From then on `awsCredentialExport` ran every time, provided that it was configured.